**I maintain an MCP server with Events and want to restructure one event's payload in a way that breaks existing subscribers. Can I just update the schema in place?**

Publish it under a new event name instead. In MCP Events (`io.modelcontextprotocol/events`, in Beta), your server describes each event type in its `events/list` response with three things: `inputSchema` for the subscription arguments, `payloadSchema` for the data delivered, and `delivery` for the supported modes (some non-empty subset of poll, push and webhook).

Under an existing name, evolve those schemas additively. A breaking change, such as your restructured payload, gets a new event name of its own.